**Which line of a cost sheet changes when leaving Claude Fable 5?**

A cost sheet that lists base prices, cache writes, and cache reads needed one edit for the models launched on September 1, 2026. Base prices stayed at Claude Fable 5's $10 / $50 USD per million tokens, and cache writes stayed as they were. The cache read line dropped to $0.25 USD per million tokens, or 0.025x base input, so 10 million cached tokens cost $2.50 to read. That figure is the prompt cache read price for Claude Fable 5.1 and Claude Mythos 5.1. Don't copy it to rows for other models, because the price depends on the model.